A team that wants to react whenever a new version of a Claude Managed Agents agent is published can subscribe a webhook endpoint to `agent.updated`. Silence after an update can be expected behavior, since a change that yields no new version emits no such event. The rest of an agent's life is covered by three other types: creation sends `agent.created`, archival sends `agent.archived`, and permanent deletion sends `agent.deleted`, after which no object remains to fetch.